**Giving a customer instructions for three clouds in one file**

A customer who wants Anthropic to encrypt certain data at rest with their own key has to create that key themselves, while the platform serving them does the registration with Anthropic. Under Enterprise Frontier Safeguards (EFS) on Claude Platform, the platform doesn't need to write the instructions from scratch. One ready-made file covers AWS KMS, Google Cloud KMS and Azure Key Vault, and says which key details to return. That file, available to copy or download, is `customer-key-setup.md`.